**Reading a "Current Accuracy" line during a RAG evaluation**

A line such as `Processed 20/100 questions. Current Accuracy: 0.7000` is an interim score: after 20 of 100 questions, 70% of answers had been judged correct. At about 5 to 6 seconds per question, these updates let a developer follow a long job. They come from the end-to-end evaluation in Anthropic's Claude Cookbook guide "Retrieval augmented generation", published July 2, 2024. The timing and score belong to its recorded run, with Claude 3 Haiku for generation and Claude 3.5 Sonnet for judging. Current models will likely yield other numbers, and rate limits may apply depending on usage tier.